Receiving `content_too_large` from the Claude API's web fetch tool points to one of two situations. In the first, a fetched PDF would push the request past the PDF page or size limits; PDFs and images already in the conversation count toward those limits, so removing them can let the fetch succeed. In the second, content that is not text, HTML or PDF, such as a ZIP file, doesn't fit in the context window. That second check doesn't apply to fetches made through dynamic filtering, where Claude filters content with code.